A ski resort's lift-and-lodging assistant, built on Claude, comes with a command that runs forty guest questions and prints a score. Its developer assumes that having this command is all the preparation needed to start tuning prompts.

It covers only the first of two prerequisites in the `/claude-api hillclimb` flow, the loop that runs an eval, reads failures, edits the app and repeats. Step 0 confirms that a runnable eval exists: a script that exercises the app on fixed prompts and prints a score. Step 0.5 is separate. It proves that the eval can be climbed by ruling out a harness, the code that runs and scores cases, that reports misleading numbers.

Both steps are hard prerequisites. The resort's command answers Step 0's opening question, and round 1 waits until the checks of Step 0.5 have also passed.